Answers that cite multiple sources are what investment teams get when they research their own archives with Claude, in Anthropic's account. The guide "The AI investment firm" gives the reason: three kinds of system, namely the firm's internal document search, its vendor data and its research management system, can all be connected to Claude Enterprise.